An executive assistant has been handed a link to a document about AI in finance and must decide who in the firm should receive it. Anthropic states the intended readers of its deployment guide for financial services in the May 5, 2026 article "Deploying Claude across financial services." The guide is built for two groups: AI leaders deciding where Claude fits inside their firm, and the engineers who will roll it out. So the assistant would send it both to the person making that decision and to the technical team carrying it through. Those readers will find a product matrix, 10 pre-built finance agent templates, customer stories, use cases by sector, and a playbook with foundation, pilot, and scale phases.